Between 50% and 70% of enterprise value is where terminal value should fall in a discounted cash flow valuation, by the rule written into Anthropic's DCF command. The ratio of terminal value to EV is one of the items validated once the model has been built. The command that sets this 50-70% range is defined in `commands/dcf.md` of the financial-analysis plugin in the anthropics/financial-services GitHub repository.